Cache writes in Claude API prompt caching are billed at 1.25x, and they can distort the test of a caching change. On a cold cache those writes dominate the measured cost, which makes a real saving look like a regression. The fix lies in how the sample is run: send the requests one after another, and start counting cost at the second request, when the cache is already warm.